Amara maintains the backend of a travel-booking app whose agent keeps notes on each traveler. To see what it has noted, she has been opening a chat and asking the agent to recite everything it remembers, which is slow and costs a conversation each time.

Claude Managed Agents makes that unnecessary. A memory store is a named container of text files mounted into the agent's environment, and everything the agent writes to that mount is a regular memory document. Amara's application can read, edit or delete those documents through the API, with full read and write access to the same files the agent uses. In the Python SDK, reading looks like this:

```python
page = client.beta.memory_stores.memories.list(
    store.id,
    view="full",
)
```

Here `store` is the traveler's memory store. The feature is in public beta and the API may change before general availability. The Python SDK adds the required `anthropic-beta` header for methods under `client.beta`.